A customer success manager reviewing machine-drafted emails finds she spends as long rereading each thread as she would writing the reply, and she isn't sure which cases should come straight to her. Shahboz Ibragimov described his arrangement at Anthropic Japan on October 16, 2026. In his Nakama fleet on Claude Managed Agents, a written rulebook defines each agent's lane, and items like pricing questions, sensitive accounts or ambiguous asks route to him. Every email draft from Henji (inbox replies), Sabaki (lead triage and first-touch emails) or Nokori (meeting follow-ups) arrives with a short summary at the top of what's going on. He doesn't have to trace the whole thread for context. He reads the summary, confirms, makes revisions and sends.